**Small team here, and we'd like the least build effort. Which way of connecting a Claude ticket classifier to our support system is simpler?**

Pull-based integration is easier to implement. Your code fetches the latest tickets from the support ticket system on a schedule and routes them with Claude at the time of each pull. The alternative, push-based integration, has the ticketing system send webhook events to your routing service; it is more web-scalable but requires you to expose a public endpoint. The easier route has its own cost: pulling too often might make unnecessary calls to the ticketing system, and pulling too rarely might make routing overly slow. Either way, the script must be wrapped in a service.